A teacher who wants help both with planning for different student groups and with improving their own instruction can get both from one Anthropic product. Lesson plans that differ by group can be built from the records the teacher keeps anyway, and coaching can be drawn from the lesson taught that day. The product that combines these two jobs, with the aim of greater classroom effectiveness, is called Claude for Teachers.